**Our team lead wants to point the PR Review Toolkit agents at our whole codebase. Is that how the plugin is meant to be used?**

No. One of the tips in the PR Review Toolkit README is "Don't over-use", and it advises focusing on changed code, not the entire codebase. The other tips cover targeting and timing. Aim a specific agent at a concern when you want a focused review. Run the agents before creating a pull request instead of afterward. Because the agents prioritize their findings, deal with the critical issues first. After making fixes, run the agents again to verify them.